The voice services manager at a logistics firm prepares a monthly review. She needs figures on calls that have already happened in Zoom Phone, along with a list of the places the system is tracking. Both come from the Dashboard tag of the Zoom Phone API, a group of GET operations under `/phone/metrics/`.

```
GET /phone/metrics/past_calls          listPastCallMetrics
GET /phone/metrics/location_tracking   listTrackedLocations
```

The first request lists past call metrics and the second lists tracked locations. Neither path contains a path parameter, so each is appended directly to the base URL `https://api.zoom.us/v2`. The partner-built Zoom plugin in Anthropic's knowledge-work-plugins repository lists both in its Phone reference, `skills/rest-api/references/phone.md`, which notes that scope names are defined per operation and should be checked on the Zoom API Hub operation page.